The WorkOS connector is WorkOS's official connector in the Claude marketplace. Once it is added to Claude, a user can manage their WorkOS workspace by writing requests in plain language. WorkOS is an enterprise-identity platform, and the connector is backed by the same API that powers the WorkOS Dashboard. Its marketplace tagline reads "Manage your WorkOS workspace from Claude."